Ski resorts publish morning snow reports drafted by a small startup's service on Claude Models on Google Cloud (Google managed). To know which resort made each call, the developer added a customer field to the JSON payload and looked for a Google-side place to register resorts.

Both instincts need adjusting. User profiles are the mechanism that attributes requests to end customers, and for this platform they are created elsewhere: in an organization on the Claude API, or alternatively in an organization on Claude Platform on AWS. Profiles on Claude Platform on AWS don't always report restrictions or bans, which matters when choosing. The ID belongs in a header and not in the request body:

```
anthropic-user-profile-id: uprof_011CZkZCu8hGbp5mYRQgUmz9
```

Each Google Cloud project that sends IDs must first be linked to the organization that creates the profiles. Requests to Claude keep using Google Cloud credentials.